TestChimp MCP, the Claude marketplace listing for the TestChimp QA platform for coding agents, handles both test plans and test code. Its listing says that test plans are kept as Markdown in the user's own repo. Where coverage is missing, it writes Playwright tests or fixes existing ones. Missing coverage is the stated condition for that writing and fixing work.